**Q: Our team is trying Computer use, a few people dictate to Claude on their phones, and someone asked about location. Does Anthropic only publish general privacy statements, or is there anything per feature?**

There are feature-specific articles for all three, in the Commercial Customers collection of the Anthropic Privacy Center at privacy.claude.com. "What personal data will be processed by Computer use?" covers the first. Voice input on phones is the subject of "What Personal data is collected when using dictation on the Claude Mobile Apps?" The location question is handled in "Does Claude use my team members' location?" The collection is written for customers of the API, the Console, and the Team and Enterprise plans.